# Code review: a Notion credential for a Claude Managed Agents vault

The change under review adds this credential to a vault, the store that supplies secrets to Managed Agents sessions:

```json
{
  "display_name": "Notion API key for sandbox",
  "auth": {
    "type": "environment_variable",
    "secret_name": "NOTION_API_KEY",
    "secret_value": "ntn_your-secret-here",
    "networking": {
      "type": "limited",
      "allowed_hosts": ["api.notion.com"]
    },
    "injection_location": { "header": true, "body": false }
  }
}
```

**On `secret_name`.** The author plans to rename it later with an update. That will not work, because `secret_name` is immutable, as are `mcp_server_url`, `token_endpoint` and `client_id` on the credentials that use them. Settle the name now. A later rename means archiving this credential, which purges its secret and releases the key, and then creating a new one.

**On the editable fields.** `display_name`, the secret value and `injection_location` can all change through an update. Starting with header-only substitution commits us to nothing permanent.

**On the key itself.** The change description says this key has far more permissions than the agent's task uses. The agent can perform any action the key allows, so unneeded permissions enlarge the damage that unexpected behavior could cause. Please issue a minimally scoped key.

**On the proposed verification step.** The author suggests reading the credential back to compare the secret. Developers and higher roles in the workspace can read vaults, but they see metadata only, because secrets are write-only. The platform also stores the value as provided without validating it, so test it by running a session and watching for an authentication or downstream error.